Chemists at a paint manufacturer love the trial of a formulation-notes assistant and want Claude's most capable models in it. Their security team has two questions first: where is safety data stored, and who reviews it?

The assistant's vendor can answer both by offering Enterprise Frontier Safeguards (EFS). With EFS, eligible customers use supported models while their safety data sits in a bucket held by either the vendor or the customer, and the team of whoever holds that bucket does the reviewing. Three conditions belong in the vendor's reply. Offering EFS to customers is in beta. The vendor must have Anthropic's approval to offer it, which it can ask about through its Anthropic account team. And it's available under the vendor's agreement with Anthropic, such as the Commercial Terms of Service and the Service Specific Terms.